**Q: My matter is in Delaware. Presumably I have to tell /claim-chart how the local elements differ from the standard ones?**

You shouldn't need to. The `/claim-chart` skill in Anthropic's claude-for-legal repository checks the practice profile's `## Company profile → Core jurisdictions` and the active matter's `matter.md`. If either names Delaware, New York or California, which the skill calls the three most common commercial fora, it tells Claude to surface the state-specific formulation of the elements alongside the baseline without asking first. The skill's stated reason is that the user shouldn't have to teach it the local rule. It offers the formulation, and the user chooses.